**How Claude asks for a refresh token from a connector's authorization server**

To get a refresh token during OAuth sign-in to a remote MCP server, Claude adds one extra scope to the scopes that it is already requesting. The trigger is the `scopes_supported` list in the authorization server's metadata: when the scope appears in that list, Claude appends it to the request. That scope is `offline_access`. A developer building a Claude connector who wants Claude to request it should check that the authorization server's metadata names it under `scopes_supported`.